# Tone settings compared across three Brand Voice examples

Brand Voice, the Tribe AI plugin for Claude Cowork, annotates the sample rewrites in its before-after-examples.md file along two lines. Voice attributes such as Confident, Data-driven, Direct and Approachable describe the character of the writing. Tone is rated from low to high on three settings, which are formality, energy and technical depth. The table shows how three of the file's examples, all written for a fictional company, set them.

| Example | Formality | Energy | Technical depth |
|---|---|---|---|
| Cold outreach email | Medium | High | Low |
| Follow-up email | Medium | Medium | Not rated |
| Enterprise proposal executive summary | High | Medium | High |

The cold outreach email has the highest energy of the three, built from active language, short sentences and urgency. Its medium formality is professional but conversational. Low technical depth keeps it on outcomes and impact instead of feature descriptions, and its terms, "buying signals" and "pipeline", are industry-specific yet accessible to a VP of Sales.

The follow-up email lowers the energy to medium, described as informative and not pushy, while its medium formality is professional without being stiff. That tone sits alongside two of its voice attributes. It is Approachable because the reader can choose, with no pressure, between a call and reading an attached report alone. It is Confident because sharing proprietary insights positions the sender as an expert.

The enterprise proposal executive summary differs most from the cold email. High formality gives it structured, precise language. Medium energy here means measured confidence, not hype. High technical depth brings in specific features and ROI math.